Two separate query tools, `query` and `query_rw`, appear together in a single Claude marketplace listing, along with a third tool called `ask_docs_question`. These three names are part of the tool set of the MotherDuck integration, through which an AI assistant is connected to a user's MotherDuck data warehouse.